`assert_signatures_in_sync` and `assert_overloads_in_sync` are the two tests named in a review rule of the anthropics/anthropic-sdk-python repository. The rule, found in REVIEW.md under "This repository's own rules", concerns a hand-written method that repeats a generated method's parameters, as `stream` and `parse` repeat `create`. A method of that kind with neither test is reported as Important.